To turn "remind me a week from Thursday" into an actual reminder, Claude has to learn what moment it is now, count forward to the right day, and then record the reminder somewhere. When building with Claude tool use on Amazon Bedrock, each need gets its own dedicated custom tool. The Claude with Amazon Bedrock course lists them as a tool for getting the current date and time, a tool for adding a duration to a date and time, and a tool for setting the reminder.